**When an MCP tool takes minutes to answer**

Sixty seconds is how long Claude Code waits by default for an HTTP MCP server to start responding. That is too short for a tool like a deployment `status` check that holds for up to five minutes after a release before reporting 5xx rates. Ten minutes, written as 600000 milliseconds, covers it. Since the limit also applies to `release` and `rollback` on the same server, slow rollouts may need a higher figure. The setting is the `timeout` field of the server's entry in `.mcp.json`, for example `"timeout": 600000`.